Membership in a Claude Enterprise organization can begin in either of two ways. One is accepting an invite, such as an invite created with the Admin API. The other is the organization's single sign-on, which applies only where it has been configured. As a result, a person can appear in the member list of such an organization without having accepted an invitation.